**`claude plugin marketplace list` as the first step for a refused plugin eval**

`claude plugin marketplace list` is the Claude Code shell command to run when `claude plugin eval` refuses a plugin with "cannot be evaluated where sessions load it". That refusal concerns a plugin installed from a marketplace added from a local path. Check the marketplace with the command, then repair whatever the error message named, for instance by restoring the marketplace directory or returning the plugin's entry to the catalog. Alternatively, skip the marketplace and give the plugin's source directory as the target.

```bash
claude plugin marketplace list
claude plugin eval ./plugins/formatter
```